**A tool call blocked by a slow callback in an Agent SDK app**

In an application built on the Agent SDK, a tool call can be blocked because a hook ran past its time limit, without the hook having returned a denial. That is the outcome for a callback hook attached to `PreToolUse`, the Claude Code event that fires before a tool call is processed: going over the timeout stops the call.